**I keep seeing "AgentCore Runtime" and "EventBridge Scheduler" mentioned alongside Claude Managed Agents on Amazon Bedrock. What job does each one do? I want an agent to produce a report every night.**

They cover two separate needs in the Claude Managed Agents beta on Amazon Bedrock.

Amazon Bedrock AgentCore Runtime is the service that executes the agent's built-in tools inside your AWS account. Every session that uses it receives a container of its own.

Amazon EventBridge Scheduler handles timing: it can start sessions on a schedule. For your nightly report, EventBridge Scheduler would start a session each night, and AgentCore Runtime would run that session's built-in tools in the session's own container.